Starting Remote Control for Claude Code in an untrusted directory normally involves answering `Trust <directory>? [y/N]` at the terminal. If either standard input or standard output of `claude remote-control` is something other than a terminal, the question can't be posed and the command exits. The error that it reports in this situation is `Workspace not trusted`. With both streams on a terminal, the command asks, and a `y` answer is saved everywhere except your home directory.